**Getting Claude to drop an outdated fact**

Nadia, an event planner, once told Claude that a conference would be held at a lakeside venue. The venue has been cancelled, and she wants that detail gone.

Her organization deploys Claude Desktop with its own model provider. There, she can ask Claude to forget something, and it can permanently delete the memory that holds it. Location matters: inside a Cowork project, Claude can delete only from that project's own memory.

In this deployment, Claude saves what the user tells it rather than its own findings. It is told to save private details, such as health, pay or a card number, only when the user asks. If it already holds a private detail and the user says that the detail has changed, Claude updates it.